**SEP-2663's example of a completed task with a tool error**

SEP-2663, the MCP Tasks Extension proposal created 2026-04-27, shows a tool call that succeeds at the protocol level but returns a tool-level error, signaled by `isError: true`. The task, an asynchronous handle for that call, reaches `completed` status and holds the tool result in its `result` field. The SEP is Final and historical, so the current specification takes precedence.

```json
{
  "jsonrpc": "2.0",
  "id": 5,
  "result": {
    "resultType": "task",
    "taskId": "786512e2-9e0d-44bd-8f29-789f820fe840",
    "status": "completed",
    "createdAt": "2025-11-25T10:30:00Z",
    "lastUpdatedAt": "2025-11-25T10:40:00Z",
    "ttlMs": 3600000,
    "result": {
      "content": [
        {
          "type": "text",
          "text": "Failed to process request: invalid input"
        }
      ],
      "isError": true
    }
  }
}
```